**Joining, leaving and listing breakout rooms on Windows**

Entering a Zoom breakout room from a Windows C++ app takes a room ID passed to `JoinBreakoutRoom`, and exiting takes `LeaveBreakoutRoom()` with no arguments. To see which rooms exist, the app calls `GetBreakoutRoomsInfoList()` and reads `GetBreakoutRoomName()` and `GetBID()` from the items of the resulting `IList<IBreakoutRoomsInfo*>`. The join, leave and list calls, per the Zoom plugin's reference for the Windows Meeting SDK, are made on `IMeetingBreakoutRoomsController`, called `pController` below.

```cpp
// Join a breakout room
pController->JoinBreakoutRoom(L"room-id");

// Leave breakout room
pController->LeaveBreakoutRoom();
```